Exponential backoff starting at one minute is the house standard for server errors at a company that builds a pest-control report writer. The same policy wraps the call that renews each exterminator's Claude credentials.

That call needs an exemption. In Linked billing, a feature of the Claude Platform OAuth beta, a refresh that got a `5xx` other than a `503` refusal, or whose network dropped after the request went out, might have worked. (A refusal is a `503` with both a `retry-after` header and top-level `"type": "error"`.) The app sends the refresh token exactly once more, right away. `auth.claude.com` must receive that second request within 30 seconds of replacing the token. The app can't see the moment of replacement, so it counts from when it sent the first request and leaves time for the second to arrive.